**Q: Finance wants to know what extra line item Claude's web fetch tool adds to our Claude API bill. Half our traffic goes through batches, if that changes anything.**

There is no extra line item. The web fetch tool, which lets Claude retrieve the full content of webpages and PDF documents, has no additional charge on the Claude API and no fee per fetch. You pay standard token costs for the fetched content that becomes part of the conversation context, so the number to forecast is tokens.

Your traffic split doesn't introduce a separate fetch price either. Web fetch tool calls made through the Message Batches API are priced the same as those in regular Messages API requests. To keep an unexpectedly large document from consuming excessive tokens, set `max_content_tokens` on the tool.